**The Store the new token command, reused with the old token**

The **Store the new token** command writes a connect token to `data/connect-token` for a Docker Compose MCP tunnel install in Claude Enterprise. After a failed switch it can also restore the old token, which is needed only if the cause can't be corrected immediately. Run it from the deployment directory and enter the old token at the prompt:

```bash
(
  sudo -v && printf 'Connect token: ' && read -rs TOKEN; echo
  [ -n "$TOKEN" ] && printf %s "$TOKEN" |
    sudo install -m 0400 -o 65532 -g 65532 /dev/stdin data/connect-token &&
    sudo ls -l data/connect-token
)
```